The Claude SDKs and the `ant` CLI find the access token from a CLI sign-in on their own. Once `ant auth login` has stored the token, an SDK client created with no arguments uses it; in the Java SDK, create the client with `fromEnv()`. One condition applies: if `ANTHROPIC_API_KEY` is set, the SDK and the CLI use that variable and don't look for a CLI sign-in.